**Q: I've been reviewing Claude for Manufacturing reports for a while. My read is that a page built from CSV exports must show how old the data is, and a bare number of errors isn't allowed. True?**

Both points hold. The Claude for Manufacturing artifact style tells the plugin's skills never to skip the freshness banner on anything built from an export. That banner opens the page before the numbers and states each source, when it last refreshed, and the window it covers. The style also says never to render a count without an example row, because a count says a problem exists while an example row shows what it is. It asks for two or three real rows per finding.